`changeParentLocation` is the Zoom Rooms API operation that changes the parent location assigned to a location. It is a `PUT` request whose path names the location by ID and ends in `location`:

```
PUT https://api.zoom.us/v2/rooms/locations/{locationId}/location
```

The Zoom plugin's `rooms.md` reference in anthropics/knowledge-work-plugins lists it under the Zoom Rooms Location tag. It is distinct from `changeZRLocation` (`PUT /rooms/{roomId}/location`), which changes a Zoom Room's location.